**Q: My team's coding agent isn't Claude Code. Can we still use the `mcp-server-dev` skills for building MCP servers, and how would we install them?**

You can, provided your agent implements the open Agent Skills standard, and there are two ways to get them. One is to check your agent's skills or extensions catalog. The other is to clone the skill directories from `plugins/mcp-server-dev/skills` in the `anthropics/claude-plugins-official` GitHub repository into your agent's skills location. Bring over each skill's `SKILL.md` file together with its `references/` folder, since that folder holds the supporting material for Model Context Protocol (MCP) development that the agent reads on demand.